An IT administrator at an engineering consultancy, Hannah, is puzzled. Her developers run a Claude Code version that has the company's in-app Entra ID sign-in, yet their model requests are still signed by their personal Azure logins.

She should look at two values in the Enterprise Admin Console. On Claude Code versions that have the organization's in-app sign-in, a developer's own credentials sign model requests when the sign-in flow is `broker` and the switch **Allow Claude Code to sign in with the browser instead of the Entra broker** is off. Claude Code in the terminal can't use the OS identity broker. As long as **Credential kind** keeps its value, no other console setting lets personal credentials sign model requests. Once Hannah turns the switch on, Claude Code 2.1.345 and later signs developers in with the browser, so she should warn them first.